**Glossary: four terms that describe browser use data handling**

Claude's browser use tool lets Claude navigate, read, and interact with webpages in a browser that your application operates. Four terms describe how its data is treated.

**Client-side tool.** A tool whose calls your application executes. Browser use is one: Claude asks for an action such as `navigate` or `left_click`, and your browser automation performs it. Anthropic does not run those browser actions, and it does not retain page content beyond standard API handling.

**Zero data retention (ZDR).** For browser use, the ZDR status is Eligible, and restrictions apply to Covered Models. The screenshots, page text, and tab state that you return in tool results are API request content. They follow your ZDR arrangement if you have one, and the standard retention policy otherwise.

**HIPAA readiness.** Browser use is outside it. The tool's HIPAA status is Not eligible, and that status is separate from the ZDR one, so ZDR eligibility does not carry over into HIPAA eligibility. The API also does not enforce this status by refusing traffic. A request that includes the browser use tool is not blocked on HIPAA grounds, which means a normal response says nothing about HIPAA coverage.

**Applicable endpoint.** The route to which these data handling terms are attached. Browser use has a single one, `/v1/messages` with the `browser` toolset. A Messages API request declares that toolset through a `tools` entry of type `browser_toolset_20260801`. The terms for that endpoint and toolset are the two statuses above: ZDR eligible with Covered Model restrictions, and not HIPAA eligible.